**What comes back after I rename an RBAC group?**

Does the Claude API just return an empty success, or do I get the group?

**Answer:** You get the group. Update RBAC Group (`POST /v1/organizations/rbac_groups/{rbac_group_id}`) returns an `RBACGroup` object. An example 200 response:

```json
{
  "id": "rbac_group_012rppKaSVsmTo6NqRDXQXNF",
  "created_at": "2024-10-30T23:58:27.427722Z",
  "name": "Engineering",
  "role_ids": [
    "rbac_role_016J8xVtKpDq3Wy9ZmN2hR4s"
  ],
  "source_type": "direct",
  "type": "rbac_group",
  "updated_at": "2024-10-30T23:58:27.427722Z"
}
```

It shows the group's `id`, `name` and `role_ids`, the `created_at` and `updated_at` timestamps, a `source_type` of `"direct"` and a `type` of `"rbac_group"`. The endpoint is limited to Claude Enterprise organizations, and groups provisioned by an identity provider (source type `"scim"`) can't be modified with it.